The completeness log for a Compliance API export run is a client-side record attesting that the run finished. It holds these values:

* The starting cursor, which marks where the traversal began.
* The terminal `last_id`, which marks where it ended.
* The number of records exported.
* The run timestamp.
* The `request-id` of the final page.

Anthropic's list endpoints provide no `total_count` or checksum, which is why the integration writes this log itself. Cursor values are opaque strings and must not be parsed.